**Is thinking with tool use still experimental? We need to know where it's available and whether it works with zero data retention.**

Thinking with tool use is a stable Claude feature. It is eligible for zero data retention (ZDR), with restrictions that apply to Covered Models.

It has stable status on each of these platforms:

- Claude API
- Amazon Bedrock, and Amazon Bedrock (bedrock-runtime)
- Claude Platform on AWS
- Claude Models on Google Cloud, both Anthropic managed and Google managed
- Microsoft Foundry

One sub-case does involve a beta: with the deprecated extended thinking type, thinking after a tool result appears only with a beta.